Dynamic filtering, in the `_20260209` and later versions of the Claude API's web search and web fetch tools, applies filters to search results by using code execution internally. Adding a `code_execution` tool is unnecessary: when dynamic filtering runs, the API provisions code execution for the request automatically, and the two tools share a single execution container. A request that does include the tool must use `code_execution_20260120` or later, because older versions are rejected alongside these web tools.